List Skills and List Versions are both `GET` operations in the Skills API on Claude Platform, and they differ in scope. List Skills works at the top level and lists skills. List Versions works inside a single skill, chosen by `{id}`, and lists the versions belonging to it.

```
GET /v1/skills                  (List Skills)
GET /v1/skills/{id}/versions    (List Versions)
```